As a tool, the Anthropic Terraform provider fits teams that want Claude Platform resources written down as code. A change to one of those resources then follows the same path as a change to any other infrastructure: it is reviewed, planned, and applied. The provider is in beta, and its resource types and their arguments can change during that period. Commit the lock file so that the timing of adopting such changes stays in your hands.